**Q: Fable and Mythos: web fetch supported? Need exact IDs.**

Yes, both families support Claude's web fetch tool, the server tool that retrieves content from specified webpages and PDF documents.

The Fable models are `claude-fable-5-2`, `claude-fable-5-1` and `claude-fable-5`. The Mythos models are `claude-mythos-5-2`, `claude-mythos-5-1`, `claude-mythos-5` and `claude-mythos-preview`. For Claude Mythos Preview, check your platform as well: web fetch with that model is available on the Claude API and Microsoft Foundry. A Messages API request in Python with a Fable model looks like this:

```python
import anthropic

client = anthropic.Anthropic()

response = client.messages.create(
    model="claude-fable-5-2",
    max_tokens=4096,
    messages=[
        {"role": "user", "content": "Outline the page at https://example.com/guide"}
    ],
    tools=[{"type": "web_fetch_20260318", "name": "web_fetch"}],
)
```